Gut feeling is all Dmitri has when his manager asks whether the new search pipeline is better. He is a data scientist with a list of test questions, each labeled with the passages that answer it.

He can compute Pass@k the way the reranking evaluation does in the Claude Cookbook guide "Enhancing RAG with contextual retrieval" (September 13, 2024). The labeled passages are called golden chunks. A query's score is the fraction of its golden chunks whose stripped text exactly equals a retrieved chunk's `original_content` within the top `k`. Pass@k averages those scores over all queries and multiplies by 100. In Python:

```python
chunks_found = 0
for golden_content in golden_contents:
    for doc in retrieved_docs[:k]:
        retrieved_content = doc["chunk"]["original_content"].strip()
        if retrieved_content == golden_content:
            chunks_found += 1
            break
query_score = chunks_found / len(golden_contents)
total_score += query_score

# after all queries
average_score = total_score / total_queries
pass_at_n = average_score * 100
```

Finding one of two golden chunks earns 0.5.